Several containers serve a wedding-planning agent at once, one per couple's session. For convenience, the C# developer plans to write each job's credential to a volume that all of the containers mount, so any of them can pick it up.

That design breaks the handling rules for per-session credentials in self-hosted sandboxes on Claude Managed Agents (beta). Each work item that a worker claims from its environment's queue can carry a per-session `secret`, named `Secret` in C# and Go. The worker uses it in place of the environment service key (`ANTHROPIC_ENVIRONMENT_KEY`).

The value should travel to exactly one place: the sandbox that serves that session. Shared volumes are ruled out, and so are sandbox images. It must also never appear in logs, so the developer should check that her logging of work items leaves `Secret` out.